The `ant.sh` script, fetched with curl and piped to `sh`, installs Anthropic's `ant` CLI on macOS, Linux and Windows Subsystem for Linux (WSL):

```bash
curl -fsSL https://platform.claude.com/install/ant.sh | sh
```

Windows users can run this same line inside WSL. A caution goes with that setup: after signing in with the CLI inside WSL, run your Claude Managed Agents (beta) code in WSL as well, so that it finds the sign-in.